**Q: My skill is already bun TypeScript. Do I have to spawn doc-extract as a subprocess?**

No. The doc-extract skill in Anthropic's Claude for Healthcare plugin tells other skills that are already in bun TypeScript to import its functions instead of shelling out:

```ts
import { extract, resolveLit } from "../doc-extract/scripts/extract";
const lit = resolveLit([myRoot]); // also checks myRoot/node_modules/.bin/lit
const text = extract(lit, "/path/to/file.pdf"); // string | null
```

Here `lit` refers to the bin provided by liteparse, the package that doc-extract uses for PDF, DOCX, XLSX and PPTX. `resolveLit([myRoot])` also checks `myRoot/node_modules/.bin/lit`. `extract` takes that result and a file path and returns `string | null`, so calling code should handle a `null` result.